The finance bundle is one example of a role-based bundle, a grouping of Agent Skills limited to what one organizational role needs in its daily workflows. It holds report generation, data validation and audit preparation. A sales bundle holds CRM operations, pipeline reporting and proposal generation, and an engineering bundle holds code review, deployment workflows and incident response. Grouping this way keeps each user's active Skill set focused.